**Sending a background task to Claude Code on the web**

Handing work off as a background task to Claude Code on the web became possible straight from a message on November 18, 2025, when Claude Code version 2.0.45 shipped. The trigger was a single leading character: a user typed an ampersand, `&`, at the front of the message. That release also introduced the `PermissionRequest` hook and support for Microsoft Foundry.